**Q: My sessions came over from my Claude Desktop zip file, but memory, skills, and project files didn't. What did I do wrong?**

When Claude Desktop (connected to Claude for Government) asked whether the file is your own export, you chose **Import sessions only**, which is meant for a file that someone else made.

If you still have the zip file, remove the import named **Claude Desktop export**. Be careful: removal also deletes anything you've added to the imported sessions since. Then import the same zip file again and click **Import as my own**.

You can skip the removal, and the other data still arrives. In that case, conversations or projects from the Claude for Government Web import can appear twice.